# Chain-aware asset matching between TRES Finance and DeBank

One wallet address can hold the same token on several blockchains. For this reason the `tres-asset-balance-validation` skill in the TRES Finance plugin for Claude Code requires that regular assets be matched with the chain taken into account. DeBank's `all_token_list` endpoint attaches a `chain` field to each token, with values such as `"eth"`, `"arb"` and `"bsc"`. TRES ties a balance to a platform through the wallet's `platforms` array or the balance's context. A per-chain match is always preferred, and cross-chain aggregation is only a fallback.

The skill translates between the two naming schemes with this table:

| DeBank `chain` | TRES platform |
|---|---|
| `eth` | ETHEREUM |
| `arb` | ARBITRUM |
| `op` | OPTIMISM |
| `matic` | POLYGON |
| `base` | BASE |
| `bsc` | BNB (Binance) |
| `avax` | AVALANCHE |
| `ftm` | FANTOM |
| `xdai` | GNOSIS |
| `era` | ZKSYNC |
| `celo` | CELO |
| `linea` | LINEA |
| `scrl` | SCROLL |
| `mnt` | MOONBEAM |

Matching proceeds in three tiers, from most to least specific.

1. **Contract plus chain.** The TRES `asset.contract.identifier` is compared with the DeBank token `id`, both lowercased, on the same chain. The skill treats this as the best and most precise match.
2. **Symbol plus chain.** Native tokens have no contract, so they are paired by `asset.symbol` (ignoring case) together with a DeBank `chain` that corresponds to the balance row's TRES platform. A wallet with ETH on both Ethereum and Arbitrum thus has each row paired with its own per-chain entry.
3. **Symbol only.** This last resort applies when a TRES native token balance fits no specific DeBank chain entry. It covers edge cases in which TRES or DeBank labels a chain differently.